Priya's wind-farm inspection agent has three needs: passing turbine logs to a helper, fanning out over hundreds of inspection reports, and consulting a second model in the middle of a turn. Her first draft put all three in one list of helpers.

Claude Managed Agents (beta) gives each job its own member of the `multiagent` block of type `multiagent_20261001`. The `subagents` member holds the roster of agents to delegate to, `workflows` controls dynamic workflow runs for work with many pieces, and `advisor` holds the advisor. An advisor is never a roster entry. In Python:

```python
multiagent={
    "type": "multiagent_20261001",
    "subagents": {"type": "enabled", "predefined_agents": [log_reader.id]},
    "workflows": {"type": "enabled"},
    "advisor": {"type": "enabled", "model": advisor_model},
}
```

Here `advisor_model` is her chosen model ID. With workflows enabled, her `system` prompt should say when to start a run. On Amazon Bedrock, `multiagent` accepts only the older `coordinator` type, and advisor models are not available.